# Design note: what is sent and what is kept in the site safety check

The site safety check compares website addresses with Anthropic's site safety list. In Claude Desktop on third-party (3P) it serves both the app's built-in browser and Claude in Chrome, Anthropic's browser extension. Sending an address and retaining data about it are separate stages, and each has its own rules.

**Sending.** From Claude Desktop 20.24353.0 onward, the built-in browser holds back an address in two situations: the name lacks a public domain, as with `wiki.acme.corp`, or the device finds the site at private IP addresses only. An internal site under a public domain, such as `wiki.example.com`, is still sent when its name has a public IP address. It is also sent when the device's lookup fails, for example with the VPN off or when the proxy alone knows the name.

**Keeping.** Anthropic retains two kinds of record.

| | Basic Claude in Chrome safety check log | Extra record for a checked site on the list |
|---|---|---|
| Contains | Account ID, IP address, request timestamp, OS/Chrome version | Host name, category on the list, whether the check was sent as a signed-in user, time |
| Leaves out | URL, page content, prompt content | Account ID, organization ID, IP address |

The basic log has the account ID and IP address but no URL. The extra record names the host but omits those identifiers, and Anthropic writes it when a checked site matches the list. For built-in browser checks, the log's account ID is empty unless the organization uses the Enterprise Admin Console.